**Timeline: the closing work of Step 4 in the clinical-trial-protocol skill**

The clinical-trial-protocol skill in Anthropic's anthropics/healthcare repository saves its progress in files under `waypoints/`. Step 4 (`04-protocol-operations`) directs Claude through this sequence.

**First, Sections 8 and 9.** Section 8 content is generated, then Section 9, which uses the results of the sample size calculation.

**Next, Section 10.** Its subsection 10.14, Abbreviations, runs about 30 lines. It is a comprehensive alphabetical list of all abbreviations in the protocol, written as "Abbreviation | Full Term", and it must be specific to that protocol, since the skill's own list is only an example.

**Then Section 11.** The References take 60-150 lines and contain 30-60 entries sorted by category, drawn from the Step 1 research data.

**The operations file.** Claude writes Sections 8-11, and only those, to the new file `waypoints/04_protocol_operations.md` and confirms that the file was created.

**The metadata update.** In `waypoints/02_protocol_metadata.json`, `step_4_status` becomes "completed", sections 9, 10, 11 and 12 join the `sections_completed` array, and `protocol_status` becomes "sections_complete". The notes are updated, and a new object tracks the protocol files:

```json
"waypoint_files": {
  "foundation": "02_protocol_foundation.md",
  "intervention": "03_protocol_intervention.md",
  "operations": "04_protocol_operations.md"
}
```

**Afterwards.** The status "sections_complete" means that final concatenation is still pending. Joining all protocol sections into one document is left to the skill's Step 5.